**Crunchbase MCP: Private Market Data Inside an AI Conversation**

Crunchbase MCP is Crunchbase's listing in the Claude marketplace, found at claude.com/marketplace/plugins/crunchbase-mcp. Its purpose is to bring private market data and predictive signals into the AI tools and agents that people already use. The listing describes three kinds of information (company data, market signals and forward-looking predictions) and says they serve to research organizations, compare performance and uncover emerging trends.

Crunchbase names its intended users as investors, go-to-market teams and product builders, and extends the invitation to "anyone else who needs answers, not just search results." That distinction between answers and results shapes how the company describes the interface. A user asks a question in plain English, and needs neither code nor technical training to do so. According to Crunchbase, the service then works out which filters, fields and connections apply, including ones the user might not have known to request, and returns a complete answer with its sources. The company contrasts this with competing MCP servers, most of which, it claims, offer only raw search and list data.

The answers draw on Crunchbase's dataset, which the company says has three inputs. The first is the aggregated activity of 80M users. The second is a pool of 1,000+ public sources. The third is a group of 600k+ people and organizations, made up of data team members, VC partners and subject-matter experts. Crunchbase claims that no other dataset combines all three.